`read:claude_tag` and `write:claude_tag` are the scopes for managing domain entries, the host allow and block rules in a Claude Tag Bundle. The Enterprise Admin API key in `ANTHROPIC_API_KEY` needs the first to read and the second to make changes. Beyond these scopes and the Claude Tag API prerequisites, you need the Bundle's `capp_` ID, and the Bundle must be attached to each channel or workspace where its entries should apply. The API is in beta and available to Claude Enterprise organizations only.